**How to save files that Claude writes during code execution (Go SDK)**

Files produced by the Claude API's code execution tool are referenced in the response by id. With the Anthropic Go SDK, getting them onto disk takes two steps: gather the ids, then download each one.

**1. Gather the ids.** Generated files are listed in `b.Content.Content`, and each entry has one `FileID`. The list exists on both result block types, `BashCodeExecutionToolResultBlock` and `CodeExecutionToolResultBlock`. On the bash block, confirm that `b.Content.Type` equals `"bash_code_execution_result"` before touching the files, `Stdout` or `ReturnCode`. Any other type means the useful field is `b.Content.ErrorCode`.

```go
var fileIDs []string
for _, block := range response.Content {
    switch b := block.AsAny().(type) {
    case anthropic.BashCodeExecutionToolResultBlock:
        if b.Content.Type == "bash_code_execution_result" {
            for _, output := range b.Content.Content {
                fileIDs = append(fileIDs, output.FileID)
            }
        } else {
            fmt.Println("error:", b.Content.ErrorCode)
        }
    case anthropic.CodeExecutionToolResultBlock:
        for _, output := range b.Content.Content {
            fileIDs = append(fileIDs, output.FileID)
        }
    }
}
```

**2. Download each file.** `client.Files.Download` takes a context, the id and an `anthropic.FileDownloadParams{}` value. It hands back an `*http.Response`, so the bytes are in `file.Body`. Copy that stream to a local file with `io.Copy`, and close both ends afterward.

```go
for _, id := range fileIDs {
    file, err := client.Files.Download(ctx, id, anthropic.FileDownloadParams{})
    if err != nil {
        log.Fatal(err)
    }
    out, err := os.Create(id)
    if err != nil {
        log.Fatal(err)
    }
    if _, err := io.Copy(out, file.Body); err != nil {
        log.Fatal(err)
    }
    file.Body.Close()
    if err := out.Close(); err != nil {
        log.Fatal(err)
    }
}
```

This version names each local file after its id. These steps also retrieve files made by Agent Skills, which need a code execution tool in the request and deliver their files as code execution output.